Building a product on Claude and offering it to outside end users affects how an audit record of Anthropic staff access becomes available. Asking for it is not an option for this kind of deployment, although attaching a customer-managed key can enable it. If the product includes Enterprise Frontier Safeguards for its customers, different guidance applies, covering when and where the record turns on. These are the Access Transparency rules for platform deployments, and questions about them go to the Anthropic account representative.